**Troubleshooting: `Your organization's launcher started a different Claude Code version`**

**Applies to:** Code sessions in Claude Desktop on 3P that start through a corporate launcher, the program an organization uses to start Claude Code. Launchers are used on macOS and Linux devices and on macOS and Linux SSH hosts.

**Symptom:** The Code session doesn't start, and a card with the title above appears.

**Cause:** Claude Desktop accepts only certain Claude Code versions from a launcher, and it reports any other version with a card that describes the problem. This particular card means that the launcher ran a version that was able to start but isn't accepted. Claude Desktop stopped that process and then showed the card.

**What doesn't help:** Sending another message in the session. The same card comes back, so a user who keeps retrying gets no further.

**What to do:**

1. Read the card's details. They name the Claude Code version, or versions, that Claude Desktop accepts.
2. Find out which Claude Code the launcher runs, and compare its version with the ones named in the details.
3. Change the launcher so that it runs the Claude Code engine at the path that Claude Desktop passes to it. A launcher is meant to run that engine and not another copy of Claude Code. On macOS, the engine's path is under `~/Library/Application Support/Claude-3p/claude-code/`.
4. Start a Code session and send a message to check the result.

If the session now starts but every reply fails because Claude Code has no working credentials, the version problem is solved and the launcher still needs to set a credential, such as `ANTHROPIC_AUTH_TOKEN` for a gateway.